**`repository_limit_exceeded` in the Claude Tag API**

`repository_limit_exceeded` comes with a `400` response when a Bundle repository update that adds an entry goes over a limit. Updates that add nothing aren't subject to these limits. The Claude Tag API is in beta, for Claude Enterprise organizations only.

| Limit | Value |
| --- | --- |
| Distinct entries in a list that you add to | 1,000 |
| GitHub organizations and personal accounts where the Bundle holds access | 32 |
| Individually named write-access repositories in one organization or account | 5,000 |
| Read-only repositories in one organization or account | 5,000 |